For a weekend demo, a freelance web developer named Jonas must get a browser page into a live call with camera and sound on, using the fewest steps possible.

The web quick start in the Custom Video guide of the partner-built Zoom plugin (Anthropic's knowledge-work-plugins GitHub repository) shows the sequence for the Zoom Video SDK:

```javascript
import ZoomVideo from '@zoom/videosdk';

const client = ZoomVideo.createClient();
await client.init('en-US', 'CDN');
await client.join(topic, signature, userName, password);

const stream = client.getMediaStream();
await stream.startVideo();
await stream.startAudio();
```

Jonas imports `ZoomVideo` from `@zoom/videosdk` and creates a client. He initializes it with `'en-US'` and `'CDN'`, then joins with four values: topic, signature, user name and password. After joining, he takes the media stream from `client.getMediaStream()`. Video and audio are started on that stream object rather than on the client, through `startVideo()` and then `startAudio()`, each awaited.